**List Compliance Role Permissions and role history**

List Compliance Role Permissions is the Claude Compliance API endpoint that reports the permissions currently granted to a role. For an audit of historical role assignments and permission changes, go to the Compliance API's Activity Feed instead and query the role-based access control (RBAC) activity types. Two examples of those types are `rbac_role_assigned` and `rbac_role_permission_added`.